**Whose rate limits and model access count when the customer pays**

Suppose Acme pays for a Claude API request that your product sends. The rate limits, usage tier, model access, and service tier in force are yours, and so are the data retention and encryption keys. The reason is that your organization runs the request even when Acme's Claude organization is charged. That is how Linked billing works: it is the beta Claude Platform OAuth feature that lets a customer pay for usage in your app.